Hitting a session budget in Claude Managed Agents pauses the session, and more than one webhook type can describe that pause. In a multiagent session, a child thread halted by the session's cap is reported as `session.thread_idled`. At the session level, the general idle notice `session.status_idled` includes budget pauses among its causes, next to tool approvals, custom tool results and waits for the next message. The type dedicated to the budget, sent no more than once per budget value, is `session.budget_reached`.